**Q: What does the reg-gap-analysis skill in claude-for-legal do?**

It compares a new AI regulation or piece of guidance with the way an organization currently governs AI, then reports where the two differ. The skill calls this comparison a diff. The result is a list of gaps, a set of priorities, and a remediation plan with owners and deadlines. The skill belongs to the ai-governance-legal plugin in Anthropic's GitHub repository anthropics/claude-for-legal, which supports in-house AI governance counsel workflows. The plugin's README describes every output as "a draft for attorney review", not a legal conclusion, so a lawyer still reviews, verifies and decides.